**Design note: typed text and keys in Claude Code 2.1.339**

Several changes in Claude Code 2.1.339 (December 7, 2026) deal with what happens to text you have typed but not sent, and with which key does what.

*An unsent message holds prompts back.* While a message sits unsent, permission prompts and questions from Claude wait. There are three ways to clear the way and answer: send the message, clear it, or press Ctrl+S to stash it.

*Multiple-choice questions accept free text.* When Claude offers a set of options, you can start typing on any of them to answer in your own words. Pressing Esc moves what you typed to the prompt. Two elements left Claude's questions in the terminal in the same release: the option previews and the "Chat about this" row.

*The VS Code extension's new look keeps text.* The new look is the version of the panel controlled by `claudeCode.newLook`. There, the Up key stopped swapping your draft for an earlier prompt and began leaving it in place. A rewind likewise carries on in the same tab, while an archived copy holds the messages that came after the rewind point.

*Two VS Code inputs changed their effect.* Typing `/effort` with no level began opening the model picker, home of the Effort slider. The shortcut that moves focus to Claude began working from the terminal too. On Windows, the cost is that Alt+Y no longer reaches programs in the terminal.